**Q: Am I right that ai-governance-legal's policy-monitor calls it out when suggested wording actually changes our position on AI, instead of slipping it in as a tweak?**

That is correct. The policy-monitor skill in Anthropic's AI Governance plugin (ai-governance-legal) distinguishes a policy position that is merely being extended from one that is genuinely changing. When the position is changing, the skill tells Claude to say so explicitly in the draft. Its sample wording is:

> "This update reflects that we now use AI in [new category] — the previous language did not cover this."

The bracketed part stands for the new area of AI use. The text remains suggested language: the skill does not update the AI policy itself, and a human reviews and approves every change.